**Two places to transform text, and one counter to keep**

Text passes through a Claude Managed Agents (beta) client at two moments: on its way out in a `user.message` event, and on its way back in an `agent.message` event. Any rewriting or formatting belongs just before the first or just after the second, which is where the Claude Agent SDK's slash commands and output styles are applied once you migrate. A turn limit is also your code's job. Keep the count in the client, in place of the SDK's `max_turns` option (`maxTurns` in TypeScript).